A public library network uses Claude to suggest catalog subject headings. An email from months ago says that the Anthropic account team "set things up," and the new admin wants to know whether any paperwork is still pending for the extra safeguards.

On Claude Platform, the quickest check for Enterprise Frontier Safeguards (EFS, in beta) is the Programs page in the Claude Console, at platform.claude.com/settings/programs. If **Enterprise Frontier Safeguards** appears there with a **Configure** button, the organization has access. Access granted by the account team is enough, so an organization in that position skips accepting the terms. The library's admin can move on to the remaining setup: adding the storage bucket that EFS requires and turning EFS on for a chosen workspace, since access alone turns it on nowhere.